**`{"type": "block"}` with default match fields in Claude Tag**

`{"type": "block"}` is the `action` that makes a Claude Tag domain entry refuse the requests its `match` selects. When the entry is added with `hosts` only, each omitted field takes its widest value: `ports` becomes every port, `methods` every method and `path_patterns` every path.

```json
{"match": {"hosts": ["ads.example.com"]}, "action": {"type": "block"}}
```

This body matches any request to `ads.example.com`. It is sent to a Bundle through the Claude Tag API, a beta available to Claude Enterprise organizations only.